**Q: How will I spot something waiting on my approval in a `data-consolidate` run?**

It comes first. In this Claude for Manufacturing skill, each key normalization still awaiting a yes gets a bold block headed **DECISION REQUIRED: APPROVE OR REJECT**, which leads both the reply and the data quality report without replacing either. The block gives the exact pair (for example `4471B` to `PN-4471-B`), why the change is proposed and its limits, the rows and quantities it touches, what approving and rejecting each do, and the reply asked for. Questions with no automatic fix, such as orphans, duplicates and missing units, are never folded into the block, and approving it resolves none of them.